A data scientist has his Voyage AI key and a Python notebook open. He wants to know what to install and whether the secret has to be typed into his code.

According to the Claude Cookbooks embeddings guide, the official `voyageai` Python package, which requests text embeddings (vectors of floating point numbers that represent text), is installed with one command:

```bash
pip install -U voyageai
```

He then creates a client object:

```python
import voyageai

vo = voyageai.Client()
```

Created without arguments, the client automatically uses the environment variable `VOYAGE_API_KEY`, so the key does not need to appear in the notebook once that variable is set. The alternative is to pass the key directly when constructing the client:

```python
vo = voyageai.Client(api_key="<your secret key>")
```

Either form gives him a `vo` object whose `embed()` method turns his texts into embeddings.